A QA engineer built a Claude Code subagent that scans test logs, and she limited it to reading files and running shell commands. Her main session now batches its work into scripts, and she wants the log scanner to work the same way.

The main session is running Code Mode, the experimental, off-by-default Claude Code feature in which Claude writes JavaScript that makes several tool calls in one step. The tool that runs that JavaScript is named `REPL`. When a subagent has a `tools` list, `REPL` goes on that list so that the subagent uses Code Mode. Her definition becomes:

```yaml
tools: Read, Bash, REPL
```

Code Mode itself is turned on by setting `CLAUDE_CODE_EXPERIMENTAL_CODE_MODE` to `1` in the shell or in `~/.claude/settings.json`.